An infrastructure engineer at a telecom company keeps one internal checklist for giving linked cloud accounts access to Anthropic's Cyber Verification Program. A linked cloud account is one the company has proved it administers. The checklist sends people to the program's page in the Verification Portal to turn on access levels under **Access on linked accounts**. A network security group that uses Claude with Enterprise Frontier Safeguards (EFS) now asks to follow it.

The checklist may not fit that group. When the Cyber Verification Program is used with EFS, some platforms need different steps to turn on program access. Before changing anything, the engineer should read Anthropic's guide "Use the Cyber Verification Program with Enterprise Frontier Safeguards" and find what applies to the group's platform, then add that branch to the checklist.